**Q: We have several investigators and I can already see authorship arguments coming. Does the protocol template in Anthropic's clinical-trial-protocol skill have a place for sorting that out?**

Section 10.1.11, "Publication and Data Sharing Policy," of `FDA-Clinical-Protocol-Template.md` (clinical-trial-protocol skill, anthropics/healthcare repository) is where publication and authorship policies are described. The template gives an example that fits your case: a study with multiple investigators might state that an Executive Committee will develop publication procedures and resolve authorship issues. It advises checking your specific contract, grant and/or Clinical Trials Agreements. If the details of the publication policy will live in the study's Manual of Procedures (MOP), the protocol should refer to the MOP at this point.